In a meeting-notes app, the assistant tries to edit a saved file that was removed last week. The developer's code throws an exception and the whole chat ends, though she would rather let the assistant know what went wrong.

The app uses the memory tool in the Claude API, where her handler runs each file operation and replies with a `tool_result` block. A failure goes back through the same block: set `is_error` to `true` and place the message in `content`. For an `insert` on a missing file, the reply looks like this:

```json
{
  "type": "tool_result",
  "tool_use_id": "toolu_01C4D5E6F7G8H9I0J1K2L3M4",
  "content": "Error: The path /memories/notes.txt does not exist",
  "is_error": true
}
```

Each memory command has its own error messages, so the wording in `content` depends on the command that failed. Anyone who has implemented the text editor tool will recognize the approach, since the two tools use similar error-handling patterns.